**Our bill went up slightly after enabling it**

*We run a retail order bot: look up an order, reply, maybe one more lookup. Switching on programmatic tool calling made it a bit pricier. Did we misconfigure something?*

Probably not, because sequential single-call workflows don't benefit from the feature. Programmatic tool calling on the Claude API lets Claude invoke tools from a script in the code execution container (`code_execution_20260120` or later), and a turn with one or two sequential calls gives that script little to consolidate.

Anthropic's internal evaluations on a production Claude model showed this on τ²-bench, which covers airline, retail and telecom domains with one or two sequential tool calls per turn. Scores stayed the same and cost rose by roughly 8 percent. Your bot has a similar call pattern.